Thirty-one focused tools, described as carrying safety annotations, are what one Claude marketplace project tracker offers to AI agents. Among them, `subtask_create`, `subtask_update` and `subtask_delete` cover subtasks, while `task_create`, `task_list`, `task_get` and `task_update` cover tasks. Epics have `epic_create`, `epic_list` and `epic_update`, and projects have `project_create`, `project_list` and `project_update`. The set also contains `tracker_init` and `tracker_dashboard`. All of these belong to Saga — Project Tracker for AI Agents.